A factory's maintenance-log analyzer has a helper that builds its Claude client behind a company proxy. The helper's type hints refer to `anthropic.Transport` and `anthropic.ProxiesTypes`, and after installing the `anthropic` Python SDK 1.x those names no longer exist.

Both were re-exports, meaning names that the SDK exposed for convenience, and 1.x removed them. `AsyncTransport` and `ProxiesDict` from `anthropic._types` were removed as well. The replacements come directly from `httpx2`, the fork of `httpx` that 1.x uses for HTTP: `httpx2.BaseTransport` and `httpx2.AsyncBaseTransport` for transports, and `httpx2.Proxy` or a plain proxy URL string for proxies.

```python
import httpx2
from anthropic import Anthropic, DefaultHttpxClient

def build_client(transport: httpx2.BaseTransport) -> Anthropic:
    return Anthropic(
        http_client=DefaultHttpxClient(proxy="http://proxy.example", transport=transport),
    )
```

Because the project now imports `httpx2` directly, it should also declare that dependency as `httpx2>=2.0`.